Aisha is leaving her platform team and handing over a Claude Code add-on. Her successor can't tell which files matter or what the scripts do, and its commands ignore the other pieces bundled alongside them.

The command-development reference in Anthropic's plugin-dev plugin, plugin-features-reference.md, gives two best practices that apply. Plugin commands should document plugin structure by explaining required files, documenting script purposes and clarifying dependencies. They should also integrate with plugin components by referencing agents for complex tasks, using skills for specialized knowledge and coordinating with hooks when relevant.

Agents are defined in the plugin's `agents/` directory, skills in its `skills/` directory, and hooks execute automatically on events. The reference's code review example names its components directly in the prompt:

```markdown
Launch the code-reviewer agent for detailed analysis.
```

```markdown
Use the code-standards skill to ensure compliance.
```